A team that sends no beta headers to the Claude Messages API can choose between two settings for the text in thinking blocks, `"summarized"` and `"omitted"`. Adding the header `thinking-display-updates-2026-08-18` opens up `"updates"`, and adding `thinking-display-titles-2026-12-01` opens up `"titles"`. The field that takes these values is `display`, inside the `thinking` object. It has to be removed when the thinking type is `"between_tools"` or `"disabled"`, because either combination fails with a 400 error whichever value is sent.